How much of a diligence review a reader sees depends on their role. Nothing is withheld from the working team. A deal lead sees every red and yellow finding (the severity colors), plus progress, decision items and next steps, but not the detail of green findings. Board members or an exec sponsor see only the top 3-5 material issues, their price/structure impact and decision items, leaving out category detail, green findings and process. These are the default tiers in deal-team-summary, a skill in Anthropic's corporate-legal plugin (claude-for-legal repository), which has Claude ask which tier applies if that is unclear.